A back end that would normally send credentials through HTTP Basic authentication needs a different approach for signing in with Claude (beta), which doesn't support that scheme. The secret comes from **Create client secret** in the Claude Console, is shown a single time, and should stay on your server and out of source code. A confidential client that uses it omits `client_assertion_type` and `client_assertion` and puts the value in the request body field `client_secret`.